A postdoc in a neuroscience lab has just received her first tissue-slide sequencing results, where every measurement comes with a position on the section. She wants written guidance on how to analyze them with the probabilistic models her lab already uses for single cells.

Anthropic's bio-research plugin, kept in the GitHub repository anthropics/knowledge-work-plugins, has a scvi-tools skill with a reference file on this topic: `references/spatial_deconvolution.md`. It covers spatial transcriptomics analysis with two scvi-tools methods. DestVI performs deconvolution, which means estimating the cell type proportions at each spot with the help of a single-cell reference. resolVI builds a spatial model that learns gene expression patterns while accounting for spatial context. If she has an annotated single-cell dataset and wants the cell mixture per spot, she follows Part 1 on DestVI. For spatially-aware representations, she follows Part 2 on resolVI.